A map tile validator loops over the job list from a tool call. One day the list arrives as a single string, and the loop treats each character as a job.

Anthropic's orchestration mode example for the Claude API (Python SDK, `claude-opus-5-6`) guards against this. When the model calls the `Workflow` tool, which launches parallel subagents, `block.input.get("subtasks", [])` goes to `run_workflow`, which first calls this:

```python
def normalize_subtasks(raw) -> list[str]:
    if isinstance(raw, str):
        try:
            raw = json.loads(raw)
        except json.JSONDecodeError:
            raw = raw.splitlines() if "\n" in raw else [raw]
    if not isinstance(raw, list):
        return []
    return [task.strip() for task in raw if isinstance(task, str) and task.strip()]
```

Arrays, JSON-encoded array strings and newline-separated lists all work. When nothing usable survives, the tool result is "Workflow error: no usable subtasks were provided." with the error flag set.